**Q: Our gateway logs the `jti` of each token the Claude Code agent proxy sends. I tried matching it to `mint_jti` in the Compliance API and got nothing. Wrong field?**

Yes, use `token_jti`. On a `ccr_agent_proxy_anthropic_oidc_token_minted` activity from `GET /v1/compliance/activities`, `token_jti` is the issued token's unique identifier, its `jti` claim, meant for matching the event to the token a gateway or cloud provider received. `mint_jti` identifies the mint attempt and is not the same value.

Three conditions govern whether `token_jti` is set: `issuance_path` must be `proxy_record` or `direct`, the token must be for a live session, and the identifier must have been readable. You will not find it on `broker_report` events or on tokens from the gateway verification test.